Hundreds of small restaurants use an inventory service whose developer wants to offer Enterprise Frontier Safeguards (EFS) on Claude Platform. Many aren't eligible for EFS, so the draft plan excludes them from both features: an open chat and a button that summarizes supplier invoices.

The exclusion is needed only for the chat. It is promptable, taking open-ended instructions and returning open-ended output, so with EFS it can serve only eligible end customers. The rest can use it with standard data retention and human review.

The invoice button is non-promptable if guardrails enforce that only the developer writes the instructions. It can then serve all its end customers with EFS, and only those who store their own safety data and review their own Safety Cases have to be eligible. For EFS on a cloud platform, including Claude Platform on AWS, start with the requirements for each kind of offering.